Wen owns a bakery and has her cousin's script count pastries in photos of the display case. She has one photo from last week that she counted by hand, 24 croissants, and she wonders whether that checked picture could help with the new ones.

It can, through one-shot prompting with images in the Claude API. One-shot means giving Claude a single worked example inside the message. Her cousin builds the user message in three parts. First comes an image block with the photo whose count is known. Next comes a text block stating the correct answer, 24 croissants. Last come the target photo and the question about it. The example gives Claude a reference point for the type of analysis wanted, which improves accuracy. Since the message now holds multiple images, each photo must be at most 2000px in height and width.